A skill usage request to the Claude API returns up to 100 results per page by default, and the page size can be set anywhere between 1 and 1000 with the `limit` query parameter. To continue past one page, take the `next_page` value from the response, treat it as an opaque cursor rather than a page number, and send it back as `page`. Both parameters belong to the beta endpoint `GET /v1/organizations/analytics/skills`, open to Claude Enterprise organizations with a `read:analytics` key.